The founder of a small startup calls the Claude API directly with an API key. Before a demo, he wants to check from his terminal that the trace export his cofounder set up is still in order, without writing any code.

A single curl command to the beta endpoint Retrieve a Telemetry Destination does it. A telemetry destination is the OTLP/HTTP endpoint that receives the organization's OpenTelemetry spans, and its ID starts with `tdst_`. On the Claude API directly, the host is `api.anthropic.com`, and the key travels as a bearer token in the `Authorization` header.

```bash
curl https://api.anthropic.com/v1/organizations/telemetry_destinations/$DESTINATION_ID \
    -H 'anthropic-version: 2026-10-21' \
    -H "Authorization: Bearer $ANTHROPIC_API_KEY"
```

He exports `DESTINATION_ID` and `ANTHROPIC_API_KEY` first. The JSON reply holds the destination's configuration, state, and most recent delivery results.